# System instructions and response checks in a multi-turn conversation

Consider a quiz application built on the Claude Messages API with `claude-opus-5-6`. It needs to place instructions correctly and to verify what comes back.

An instruction that governs the conversation from its first turn, such as replying with only the letter of the correct option, goes in the top-level `system` field (`system_` in Ruby, `System` in C# and Go). An instruction that starts later has another home on models that support mid-conversation system messages: a message with `"role": "system"`, inserted right after a user turn and kept there in subsequent requests. Its authority equals that of the top-level field, and the prompt cache for earlier content survives the addition.

Instructions don't guarantee how a reply starts, so the application validates it. A `claude-opus-5-6` response may begin with a `thinking` block or, for a simple question, consist of a `text` block alone. This Python SDK code looks the block up by `type` in the returned `message`:

```python
answer = next(
    (block.text.strip() for block in message.content if block.type == "text"), None
)
valid = answer in ("A", "B", "C")
```

When `valid` is false, `stop_reason` selects the response. A value of `max_tokens` means that the text block might be absent, and the fix is to resend with a higher limit. A value of `refusal` means that Claude declined, and the request can be retried on another model. Other values call for resending or reporting the failure.

A `thinking` block with an empty `thinking` field is normal when no summary was requested. Those tokens are still billed as output (31 output tokens in one single-letter example), and a lower effort level uses fewer.